**I committed a `deploy` skill to our repo, but on my laptop `/deploy` runs an old one I wrote months ago. Shouldn't the project's version be more specific and win?**

In Claude Code, the personal skill wins over the project skill. When skills share a name across these locations, the order is:

1. Enterprise: `.claude/skills/` in the managed settings directory that your organization deploys
2. Personal: `~/.claude/skills/`
3. Project: `.claude/skills/` in the repository

Enterprise beats personal, and personal beats project. With `deploy` in both `~/.claude/skills/` and the project's `.claude/skills/`, `/deploy` runs the personal one, which explains what you're seeing. Rename or remove your personal copy if you want `/deploy` to run the project's skill.